If a long agent run on Claude Haiku 4.5 or a Claude 4.6 or later model starts winding down with work unfinished, an approaching context limit may be the reason. Claude sometimes moves toward an ending at that point. Where the harness compacts context or supports saving it to external files (Claude Code is an example), add that detail to the prompt so Claude can behave accordingly. For the handoff between windows, models with context awareness, meaning Claude Sonnet 4.5 and Claude Haiku 4.5, which track their remaining context, pair well with the memory tool.